With scheduled tasks, the Compliance API's Delete project endpoint has only a partial effect. Used on a project in claude.ai's new projects experience, it ends some of the project's scheduled tasks, while others can keep running after the project is deleted. The way to remove one of the survivors is through its owner: the user who owns a task can delete it in claude.ai. Only Claude Enterprise organizations can call the endpoint.